**Trying MCP setup in an empty folder**

An empty folder is enough for a first experiment with outside tools in Claude Code, so no existing codebase is required. Open a terminal in that folder, or in any other project directory, and confirm that Claude Code is both installed and authenticated. With those two conditions met, you are ready to connect an MCP (Model Context Protocol) server, the component that supplies the extra tools, using the Claude Code CLI.